# Worked example: building a reading list table in Claude Docs

Priya edits a doc in Claude Docs on a Mac laptop and wants a table of books, made entirely from the keyboard.

She types / to open the insert menu and keeps typing to filter it down to the table. The Down arrow and Up arrow keys move through the choices, and Return or Tab chooses one; Escape would dismiss the menu. The mention list (@) and the emoji list (:) use the same keys.

After filling in the last cell, she presses Tab, which adds a row. One press too many leaves an extra row, so Cmd+Z (Ctrl+Z on Windows) removes it.

For new columns, she presses Fn+Shift+F10 in a cell. The shortcut is Shift+F10, with Fn added on Mac laptops, and the Menu key does the same on Windows keyboards that have one. The menu, announced as "Cell actions" by screen readers, opens with focus on its first item. She arrows to the insert command and presses Return (Space also works). Cmd+Y (Ctrl+Y on Windows) then inserts another column. Escape or Tab would have returned her to the cell.

With the cursor in the author column, she reopens the menu and picks "Sort column ascending." The two sort commands appear only when the table has at least two rows below its header row and no cells merged across rows. "Merge cells" appears only with more than one cell selected.

To comment on the whole table, she clears her selection and presses Cmd+F6 (Ctrl+F6 on Windows) to reach "More actions." Return opens a menu for commenting on, reacting to, or deleting the table.